Two identifiers appear in an example Claude Messages API response that calls a tool: `msg_014p7gG3wDgGV9EUtLvnow3U` at the top level, naming the message, and `toolu_01T1x1fJ34qAmk2tNTrN7Up6` inside the `tool_use` block, naming the call. Only the second connects the tool's output to the call. When returning that output in a `tool_result` block, put the call's identifier in the field named `tool_use_id`:

```json
"tool_use_id": "toolu_01T1x1fJ34qAmk2tNTrN7Up6"
```